The Claude for Open Source Program is Anthropic's offer of 6 free months of Claude Max 20x, and community builders are one group it asks to apply. A person fits this group when one of their repos has had 20 or more unique external contributors with merged pull requests. That count must fall within the last 12 months.